"Keep a pause through a database restore" is the procedure for preserving agent pauses when a self-hosted Claude Managed Agents database is replaced with a backup. A restore lifts pauses made after the backup, including pauses that came from risk detection. Follow this procedure unless you're sure that no agent was paused and no sandbox was force-stopped since the backup. It leads back to the regular restore steps.